While writing the description for a new tool that wraps her shipping subagent, a backend engineer at an online furniture shop wants to show what an order number looks like. The quickest option is to paste one from yesterday's orders.

Anthropic's single-agent-loop-kit repository warns against this in step 4 of its skill, the step that keeps a subagent but has the main agent call it as a tool. A real id should not appear as an example in the tool's description or in its schema. The reason is that the main agent can quote that id to a user.

The skill gives two alternatives. She can describe the format of the id in words, or she can use an example id that cannot exist. Either one shows the main agent what the field looks like without handing it a real value to repeat.